Testing once and calling it good enough is the riskiest of the three typical ways to handle a newly drafted Claude prompt. It carries a significant risk that the prompt breaks in production when users provide unexpected inputs. The alternatives are to test a few times and tweak for corner cases, or to score the prompt in an evaluation pipeline of automated tests.